`<thinking>` and `<answer>` are XML tags that combine with chain-of-thought prompting, the technique in which Claude explains its step-by-step thinking process. A reference answer in the Claude Cookbook guide "Retrieval augmented generation" (July 2, 2024) describes using tags like these to prompt Claude's reasoning explicitly, and it offers this instruction as an example:

```
Before answering, explain your reasoning step-by-step in <thinking> tags
```